Uncertainty estimates for RNA velocity, the estimated future state of cells, are something veloVI provides, says the veloVI reference of the scvi-tools skill in Anthropic's bio-research plugin. The reference obtains them by asking the trained model, named `vae`, for 100 samples and receiving a pair of values. The first holds the velocity and the second, `velocity_std`, is the one treated as the uncertainty. The method that produces both is `vae.get_velocity`.

```python
velocity_mean, velocity_std = vae.get_velocity(n_samples=100, return_mean=True, return_numpy=True)
```